**Q: We call Claude through a cloud platform's client in the Anthropic SDK. Can I still filter spans on `server.address = api.anthropic.com`?**

That filter would miss those calls. On an Anthropic SDK OpenTelemetry span for a request, the string attribute `server.address` holds the host of the client's base URL. The value `api.anthropic.com` is only the default. A cloud platform's client reports that platform's host instead, and a client with a different base URL reports the host of that URL. Another way to recognize these spans is the instrumentation scope: SDK spans use `com.anthropic.sdk.<language>`, with `.<platform>` added on a cloud platform's client.